# Questions and Answers: Structure of a `.claude/plugin-name.local.md` File

These answers follow the parsing guide in the plugin-settings skill, one of the skills in the plugin-dev toolkit for Claude Code plugins (anthropics/claude-plugins-official). A settings file begins with YAML frontmatter between two `---` marker lines, and a markdown body follows.

**How can a script tell whether the frontmatter markers are present?**
It counts lines consisting only of `---`. A count below 2 means that the file is invalid because frontmatter markers are missing, and the guide's script prints that error to stderr and runs `exit 1`.

```bash
MARKER_COUNT=$(grep -c '^---$' "$FILE" 2>/dev/null || echo "0")
```

**What if the markdown body uses `---` as a separator?**
The guide states that parsing still works, since just the first two markers bound the frontmatter. Its body extractor counts markers and prints lines once the second has passed:

```bash
BODY=$(awk '/^---$/{i++; next} i>=2' "$FILE")
```

**How are lists and other complex YAML read?**
The guide offers `yq`, installed through `brew install yq`. After the frontmatter is extracted into `FRONTMATTER`, `yq '.enabled'` returns one field. For a list, `yq -o json` emits JSON that `jq -r '.[]'` splits into items:

```bash
LIST=$(echo "$FRONTMATTER" | yq -o json '.list_field')

echo "$LIST" | jq -r '.[]' | while read -r item; do
  echo "Item: $item"
done
```

**Should every script use `yq`?**
No. The guide's recommendation is "Use sed/grep for simple fields, yq for complex structures." It credits `yq` with proper YAML parsing and better list/object support, and it counts against the tool that it is an additional dependency, has to be installed and may not be available on all systems.